**`resumption_token_invalid` compared with `resumption_token_unusable`**

`resumption_token_invalid` and `resumption_token_unusable` are the two 400 codes for a rejected resumption token in Resumable Messages (Claude Platform, beta).

- `resumption_token_invalid`: the token is malformed or wasn't issued by Anthropic. Send the token unchanged.
- `resumption_token_unusable`: the token expired, the request is outside the token's scope, or the API can't use the token. For a scope problem, resend from inside the scope. For the rest, continue without a token by retrying an earlier resuming request, starting again, or asking Claude to continue.